The purchase agreement was signed last night, and a junior associate on secondment must turn it into a list of everything needed before closing. Mode 1 of the closing-checklist skill, part of the corporate-legal plugin in Anthropic's claude-for-legal repository, initializes that list from a signed or near-final purchase agreement. It tells Claude to extract three things: every condition precedent, every closing deliverable (from the closing deliverables schedule or the corresponding section), and every covenant with a pre-closing deadline. Each becomes a checklist item with a cite to the agreement section it came from, in the style of the template's "Purchase Agreement §7.1(a)". Because the location of conditions precedent varies by agreement, the skill directs Claude to read the actual section headings. The associate's list is still a draft for attorney review, as with all of the plugin's output.